Aura Intelligence lowered its unclassified data rates to under 8% across industries by using Claude in Amazon Bedrock, according to Anthropic's case study of the workforce analytics company. The unclassified data rate is the share of data left without a category. The case study calls it a crucial metric for Aura's customers, who make significant financial decisions based on the insights that Aura delivers.